`api://<APP_ID>` is the identifier URI format to give the Microsoft Entra app registration that represents the Claude API audience in Workload Identity Federation. `<APP_ID>` is that registration's client ID. Entra accepts this format everywhere. An `https://` identifier URI is allowed only for verified domains of your own tenant, which means most tenants cannot register something like `https://api.anthropic.com`.

```bash
az ad app update --id "$APP_ID" \
  --identifier-uris "api://$APP_ID" \
  --set api.requestedAccessTokenVersion=2
```